**Required and optional fields of the computer use entry**

`type` is the only field that a computer use toolset entry must contain, and its value is `computer_toolset_20260801`. This object in the `tools` array of a Claude API request is already complete:

```json
{ "type": "computer_toolset_20260801" }
```

Three more fields may be added. `configs` holds settings for individual member tools (actions such as `zoom`), `cache_control` places a prompt caching breakpoint at the toolset definition, and `allowed_callers` accepts exactly one value, `["direct"]`.